**Q: Sorry if this is basic! I keep seeing "thinking" mentioned around the Claude API. What is it, and am I stuck looking at all of it?**

Thinking is the Claude Platform feature that lets Claude reason through a problem before it gives an answer. You aren't stuck with all of it: as the developer, you choose how much of that reasoning you see. One option for an app is to show a summary of Claude's thinking as it streams in, followed by the answer.

The request's `thinking` field configures the feature, and responses carry `thinking` blocks. Thinking also works with tool use. With adaptive thinking, Claude reasons before the first tool call when the request calls for it, and after a tool result when the result calls for it.